The maintainer of an open-source Python library keeps two kinds of files in his repository: ordinary source code and separate stub files. Before adding a type-checking tool to Claude Code, he needs to know that it handles both kinds, and that the size of his project won't rule it out.

Pyright LSP, a Claude marketplace plugin that brings Microsoft's Pyright type checker into Claude Code, covers both concerns. It supports `.py` files and also `.pyi` stub files. According to its listing, the plugin provides real-time type checking, error detection and code intelligence for Python projects of any size. His library therefore qualifies whether it has a handful of modules or a great many, and the stubs are supported alongside the source files.